With his museum audio-guide prototype nearly done, a freelancer plans to drop from Claude Max to Pro. He still has $60 USD of this cycle's API allowance and is rushing to generate all his scripts tonight in case it vanishes.

He has until the expiry date. When a Max, Ultra, or Team plan is canceled, refunded, or downgraded to an ineligible plan such as Pro, new Claude API credits stop when the plan ends. Credits already in the linked Claude Console organization remain usable until they expire, which is the end of the billing cycle (monthly for annual plans), with no rollover. He can read the exact date in the **Promotional credits** section of `platform.claude.com/spending/billing` and schedule the remaining work before it.